**Claude Code provider variables for Amazon services**

`CLAUDE_CODE_USE_BEDROCK`, `CLAUDE_CODE_USE_MANTLE`, and `CLAUDE_CODE_USE_ANTHROPIC_AWS` are the environment variables that point Claude Code at an Amazon-hosted provider. Each one selects a different target:

- `CLAUDE_CODE_USE_BEDROCK` makes Claude Code use Amazon Bedrock.
- `CLAUDE_CODE_USE_MANTLE` makes it use the Amazon Bedrock Mantle endpoint.
- `CLAUDE_CODE_USE_ANTHROPIC_AWS` makes it use Claude Platform on AWS.

Although Mantle is an Amazon Bedrock endpoint, it has a variable of its own, separate from the general Bedrock one.